Ask Aya's future has two sides, in the description given by Alistair Stephenson, Chief Strategy and Impact Officer of the National Domestic Workers Alliance (NDWA). Speaking with Anthropic about the AI support tool, which NDWA built on Claude, he said: "The future of Ask Aya is both individual and collective: helping one worker in one hard moment, and helping the workforce as a whole build more power."